**My manager said, "Tag the claude.ai projects so no single person on Claude Enterprise goes over their allowance." Which tag setting does that?**

There isn't one, because per-person limits belong to a different API. To set a spend limit on each member of your organization, use the Spend Limits API. Project tags, which are in beta for Claude Enterprise, have another job: they label claude.ai projects with codes such as `cost_code` set to `CC-4410`, and reports group usage and cost under those codes. A tag tells finance which category a project's spend belongs to. When the request is a limit for each member, as your manager's is, the Spend Limits API is the tool for it.